**Managed settings compared with a managed CLAUDE.md in Claude Code**

Managed settings and a managed CLAUDE.md are two tools an organization has for shaping Claude Code, and they serve different purposes. Managed settings handle technical enforcement: the client applies their rules regardless of what Claude decides to do. A managed CLAUDE.md, the centrally deployed markdown instruction file, handles behavioral guidance. Its instructions shape how Claude works, but they are not a hard enforcement layer. An administrator uses settings for the first purpose and CLAUDE.md for the second.